Sofia works inside tmux at her desk and in a plain terminal when traveling. She runs agent teams in Claude Code and wants teammates in separate panes where possible, but they all appear in her main pane.

That is the default of the `teammateMode` setting, which picks where teammates are shown:

* `"in-process"` (default): inside the main terminal pane.
* `"auto"`: split panes inside tmux, or inside iTerm2 with `it2` on the `PATH` or tmux installed; in-process otherwise.
* `"tmux"`: split panes on macOS, Linux, or WSL, using tmux or iTerm2 as detected from the terminal.
* `"iterm2"`: iTerm2 native split panes through the `it2` CLI.

Because her setup varies, `"auto"` suits her:

```json
{
  "teammateMode": "auto"
}
```